The `digest` skill in Anthropic's Enterprise Search plugin names three situations in its description where it should be used. The first is catching up after time away. The second is starting the day and wanting a summary of mentions and action items. The third is reviewing a week's decisions and document updates, grouped by project. In each case the skill generates a daily or weekly digest of activity across all the sources the user has connected.